**Q: First step for moving memory from my current AI service into Claude?**

Export it from that service with Anthropic's recommended prompt, which gathers your context in one chat. It asks for every stored memory and learned context in a single code block, verbatim where possible, with nothing summarized, grouped or omitted, followed by confirmation that the set is complete. Claude's imports are experimental and may not always succeed.

```
I'm moving to another service and need to export my data. List every memory you have stored about me, as well as any context you've learned about me from past conversations. Output everything in a single code block so I can easily copy it. Format each entry as: [date saved, if available] - memory content. Make sure to cover all of the following — preserve my words verbatim where possible: Instructions I've given you about how to respond (tone, format, style, 'always do X', 'never do Y'). Personal details: name, location, job, family, interests. Projects, goals, and recurring topics. Tools, languages, and frameworks I use. Preferences and corrections I've made to your behavior. Any other stored context not covered above. Do not summarize, group, or omit any entries. After the code block, confirm whether that is the complete set or if any remain.
```